**I wrote my own system prompt for an Agent SDK agent running Opus 5. I assumed Claude Code still tells it to hold back on spawning subagents. Right?**

Not in your setup. Claude Code's line telling Claude not to call the Agent tool (which launches subagents) unless asked belongs to the system prompt Claude Code builds under the `claude_code` preset when the model is Claude Opus 5. With a custom prompt, or with no `systemPrompt` at all, Claude Code doesn't build its system prompt, and that line is missing.

To get comparable steering, copy the delegation instruction from the Opus 5 prompting guide into your own prompt; it can be added to any prompt. It only steers Claude, so set the depth, concurrency and spend limits too.